**Paying for Claude through Azure or Google Cloud**

A company already set up on Azure can use Claude through Azure-native endpoints and be charged via the Azure Marketplace; that route is Microsoft Foundry. A company whose billing runs through Google Cloud has a route of its own, where the operator is Anthropic or Google. Its name is Claude Models on Google Cloud.